Get Session (Amazon Bedrock), the beta Claude API endpoint for retrieving a Managed Agents session, is called in Anthropic's example at a regional AWS host, `https://bedrock.$AWS_REGION.amazonaws.com`. Authentication in that example relies on AWS credentials. The request is signed with SigV4, the AWS request-signing scheme, using the string `aws:amz:$AWS_REGION:bedrock`, and the AWS session token travels in the `x-amz-security-token` header.

```bash
--aws-sigv4 "aws:amz:$AWS_REGION:bedrock" \
--user "$AWS_ACCESS_KEY_ID:$AWS_SECRET_ACCESS_KEY" \
-H "x-amz-security-token: $AWS_SESSION_TOKEN"
```